**A connector result in my Compliance API remote session transcript shows just a file path and a few lines of preview. Can I get the real output?**

Check the end of the `tool_result` block. In some Claude Enterprise organizations, a connector's result can be saved to a file, and the transcript's tool result then holds that file's path plus a short preview. After those come one or more `text` entries, each beginning with this line and continuing with saved text:

```
[Text from file <path>]
```

Read all of the entries, since there may be several. They aren't guaranteed, though: they can be missing, for example when the result was too long to show in the conversation.